**What review skills come with the commercial-legal plugin, and how do they differ?**

Anthropic's Commercial Counsel plugin in the claude-for-legal repository has three review skills. vendor-agreement-review performs a full analysis of where a contract deviates from the team's playbook and supplies redlines. nda-review is a fast GREEN/YELLOW/RED triage, so legal only reads the NDAs that need it. saas-msa-review is a subscription-specific overlay covering auto-renewal, price escalation, data exit and SLAs.

A related skill, stakeholder-summary, takes a legal review and produces a two-paragraph business translation of it.